An event may arrive from the Activity Feed before any published checkpoint of the beta Access Transparency log reaches its position. Requesting an inclusion proof then fails briefly, and waiting a little before retrying is the right response. An index the feed never served fails identically, but a checkpoint covering it might never be published. Nothing in the reply separates the two situations. In both, the Compliance API endpoint `GET /v1/compliance/transparency_log/inclusion` answers with status `404`.